**Offline status within seconds, and a shared gateway check**

When the Claude Code CLI exits or the terminal it runs in is closed, the session is marked offline in a matter of seconds; that timing dates from release 2.1.236. One release earlier, 2.1.235 extended the enterprise-gateway availability check used at interactive startup to `claude rc`. Each of these is a change to Claude Code's Remote Control feature.